Before a client call, an account director named Tom checks his email, the team chat, shared folders and meeting notes, and still misses something a colleague recorded elsewhere. He wonders how a busy investment firm dealt with information split across so many places.

Airtree, a venture capital firm with $2 billion in funds under management, connected Claude Cowork to most of the tools its team relies on day to day. Cowork is a product that lets Claude complete tasks autonomously for non-technical knowledge work. Partner Jackie Vullinghs listed the connections for Anthropic: Notion, Slack, Google Drive, Affinity, Gmail, Granola, Harmonic, Canva and Webflow. She said the biggest wins came from making it easy to surface information that was previously siloed across those systems. Earlier, she said, Airtree's main pain point was scattered information, not lack of access to it.